After each election season, a polling company has thousands of open-ended survey answers to code and interpret. Its script loops over them, sending one request at a time to Claude Fable 5.2 at full price, although nobody reads the results until the report is assembled.

Sending the same work through the Batch API (the Message Batches API) cuts the cost in half: batch requests are 50% off the base price. On Claude Fable 5.2 the discount covers input tokens and output tokens alike, so the base rates of $8 and $40 per million tokens become $4 and $20.

For a run with 30 million input tokens and 5 million output tokens, base pricing gives $240 plus $200, or $440. Submitted as batch requests, the run costs $120 plus $100, or $220.